Five assistant turns on Claude Fable 5.1 leave five `thinking` blocks, numbered 1 to 5. A harness that resends 3, 4, 5 to the Claude API passes, and so does one that resends 1, 2, 3 or 2, 3, 4. Resending 1, 2, 4, 5 does not: block 4 follows a gap, so the API rejects it. Changing the order fails in the same way. The accepted sets are unbroken runs trimmed only at the ends, which is the contiguous-window requirement of preserved thinking, the check that keeps replayed reasoning bound to its original conversation.